`order` sets the sort direction, `asc` or `desc`, on `GET /v1/organizations/analytics/skills`, the Claude API's beta Get Skill Usage endpoint (Claude Enterprise, `read:analytics` scope). It applies to the field named in `order_by`, or to the default sort field, `skill_name`, when `order_by` is omitted. The default is `asc` for the endpoint's sort column and `desc` when `order_by` names a metric, producing a top-N ranking. Sorting parameters return 400 alongside `group_by[]` or a `product`, `rbac_group_id` or `user_id` filter.

```http
GET /v1/organizations/analytics/skills?order_by=distinct_user_count&order=asc
```